**WebFetch and hostnames without a dot**

WebFetch, the Claude Code tool for looking things up on web pages, refuses `localhost`. It also refuses every other hostname that contains no dot, which is why Claude may be unable to fetch a local or intranet server with it. For such a server, ask Claude to make the request with `curl` through the Bash tool, which executes shell commands in your environment.